**Picking tool calls out of mixed beta content in C#**

A program that cares only about tool calls still receives a read-only list in which each element may be any of 18 block variants. In the Anthropic C# SDK that list is `BetaMessage.Content`, typed `IReadOnlyList<BetaContentBlock>`. Each element is tested with a method that hands back the concrete block through an `out` parameter. Compaction blocks use `TryPickCompaction(out BetaCompactionBlock? compaction)`, tool calls use `TryPickToolUse`, and the whole family is known as `TryPick*`.

```csharp
foreach (BetaContentBlock block in resp.Content)
{
    if (block.TryPickToolUse(out BetaToolUseBlock? tu))
    {
        // tu is the tool call
    }
}
```